**`StartActivity("summarize_issues")` as a parent span for the Anthropic C# SDK**

`StartActivity` is the method of `ActivitySource`, in `System.Diagnostics`, that opens one of your own OpenTelemetry spans in C#. Placed in a `using` block, it wraps whatever Anthropic SDK call is made inside, so your span becomes the parent of the SDK span. In this example the call is `client.Beta.Sessions.Events.Send`, in the SDK's beta namespace, and `parameters` holds a `user.message` event.

```csharp
var source = new ActivitySource("MyService");

using (source.StartActivity("summarize_issues"))
{
    await client.Beta.Sessions.Events.Send(session.ID, parameters);
}
```